An operations lead at a software company has AI access to Contentful working in one environment. Her team then starts work in a second environment, and she asks whether the AI connection is ready to use there too.

The answer depends on whether the Contentful Remote MCP App is installed in that second environment. The Contentful MCP listing in the Claude marketplace gives this as its requirement: "This app must be installed in a Contentful environment before the Remote MCP server can be used within that environment."

The condition is tied to the individual environment. Her first step is to install the app in the new one. Once it is installed, space admins get the dashboard that controls which Contentful tools are available to AI clients.